Anthropic's Claude enterprise solutions page lists ten security, compliance and admin controls:

- Single sign-on (SSO/SAML) and domain capture
- SOC 2, ISO 27001, GDPR and CCPA compliance
- Usage analytics and reporting
- Directory sync (SCIM)
- Spend controls
- Data retention controls
- Compliance API
- HIPAA-ready offering
- Audit logs and OpenTelemetry monitoring
- Role-based access control

A footnote limits two of them: data retention controls and audit logs are currently available on Claude Enterprise only.